**Q: Hi! Our remote MCP server has a few tools anyone can use and others that need an account. It uses OAuth. Is there a way for the open tools to work in Claude without signing in first?**

Yes, with a setting called "Sign in when needed." While adding the server to Claude as a custom connector with the "OAuth" sign-in method, open the three-dot menu under Other options and turn on "Sign in when needed." Tools that don't need an account then work right away. The setting is part of the setup flow on individual Pro and Max plans, and also part of the flow used to add a connector to a Team or Enterprise organization under Organization settings > Connectors.